**Can one slash command mix shell output and file contents? I believe so, but I'd like to see it before I build mine.**

It can, and the command-development skill in Anthropic's plugin-dev plugin names this the context gathering pattern for Claude Code slash commands:

```markdown
---
allowed-tools: Bash(git:*), Read
---

Context: !`git status`
Files: @file1 @file2

Analyze...
```

The frontmatter lists two tools: Bash scoped to git commands, and `Read`. In the body, the exclamation mark with a backticked command brings in the output of `git status`, while the `@` syntax references the two files. Both come ahead of the analysis instruction. The skill gives the pattern's purpose as informed decision making.